**After adding an unrelated library to our Java project, Claude requests stopped carrying trace context. Could a dependency really cause that?**

It could. Tracing in the Anthropic Java SDK needs `opentelemetry-api` at version 1.57.0 or later, and another dependency can set it below that. The symptoms are one or both of these: the SDK's spans don't arrive at the tracer provider you registered, or the trace context isn't sent to the Claude API.

Check which version of `opentelemetry-api` your build ends up with. If it is older than 1.57.0, upgrade it to 1.57.0 or a later release.